Between 5 and 10 of the top similar trials are to be listed, each with five details: NCT ID (the trial identifier), title, phase, status and key findings. Alongside that list goes a recommended FDA pathway, with 510(k), PMA, De Novo, IND, NDA and BLA given as examples, plus the rationale for selecting it and the major regulatory considerations. Both requirements come from the research summary template of the clinical-trial-protocol skill in Anthropic's anthropics/healthcare repository on GitHub, whose README states that its output is not medical, legal or regulatory advice.